The `oss-review` skill in the ip-legal plugin of Anthropic's claude-for-legal repository has Claude flag four kinds of packages while classifying dependencies. Dual-licensed packages are flagged because the license chosen may change obligations. Deprecated packages, no longer maintained, raise the question of a supported replacement. Packages with a permissive top-level license are flagged when a transitive dependency is copyleft. Packages that changed license recently, with Redis, MongoDB, Elastic and HashiCorp as the named examples, need a check that the pinned version is under the license the team thinks it is.